**Worked example: totaling a Claude Enterprise Analytics API cost report by model**

A finance analyst at a Claude Enterprise organization groups a cost report from the Claude Enterprise Analytics API by `model` and wants dollar totals. Suppose two of the stored rows, one from October 2026 and one from November 2026, belong to no model:

| Date (UTC) | `model` | Amount |
| --- | --- | --- |
| October 2026 | `"no-model"` | `"41280.000000"` |
| November 2026 | `null` | `"1000.000000"` |

**Converting the amounts.** The API sends currency as decimal strings counted in cents, which makes `"41280.000000"` equal to $412.80 USD. The analyst parses each string as a decimal and divides by 100. Binary floating-point parsing is to be avoided when values might exceed several million dollars, so this Python code uses `Decimal`:

```python
from decimal import Decimal

amounts = ["41280.000000", "1000.000000"]
total = sum(Decimal(a) for a in amounts) / 100  # 422.80 dollars
```

**Labeling the rows.** Usage or cost with no model attribution, such as code execution and some flat fees, arrives with `model: null`, and `context_window` can be `null` as well. Some such rows dated before November 1, 2026 (UTC) say `"no-model"` in place of `null`. The two values mean the same thing, so both rows go into one unattributed bucket worth $422.80.

**Switching the grouping.** If the analyst groups by `product` next, a similar bucket can show up as `product: null`, holding amounts not tied to a known product. Part of it can be cost from the last few hours that a later data refresh will assign to a product. The change to `group_by[]` also makes this a new query: a pagination cursor from the model report would trigger a 400 error, so the analyst begins on the first page with no cursor.